From a fresh project directory, a Ruby developer reaches Claude in two stages: set up dependencies, then write the request. Bundler handles the first stage, with `bundle init` followed by `bundle add anthropic`. The second stage happens in `quickstart.rb`, which starts with `require "anthropic"` and creates a client. The method of the Anthropic Ruby SDK that delivers the user's question to `claude-opus-5-6` is `client.messages.create`.

```ruby
require "anthropic"

client = Anthropic::Client.new
message = client.messages.create(model: Anthropic::Model::CLAUDE_OPUS_5_6, max_tokens: 1000, messages: [{role: "user", content: "Why do batteries degrade?"}])
```